**Q: My batch has been running for a while and the succeeded count is still 0. I wanted to drive a progress bar from it. Is something stuck?**

A zero there is expected. In the Claude API's Message Batches API, the `MessageBatch` object's `request_counts` tallies requests as `processing`, `succeeded`, `errored`, `canceled` and `expired`, each defaulting to 0. Requests start as `processing` and move to another status only once processing of the entire batch ends. Until then, the other four counts stay at zero, so they can't feed a progress bar.

The five values always add up to the total number of requests. A 200-request batch that is still running shows:

```json
{"canceled": 0, "errored": 0, "expired": 0, "processing": 200, "succeeded": 0}
```